The CockroachDB plugin for Claude Code provides three core MCP (Model Context Protocol) tools: execute SQL, list schemas and list tables. According to the plugin's listing in the Claude plugin marketplace, these tools let a user explore database structure, run queries and manage data on a CockroachDB cluster without leaving the coding session in Claude Code.